**Q: I install Claude Code on our SSH servers by hand. What did Claude Desktop 19.56994.1 need from me?**

Claude Desktop v19.56994.1, released December 22, 2026, changed the Claude Code version that SSH hosts need for Code sessions to 2.1.355. Administrators who install Claude Code on SSH hosts themselves, or who serve it from their own mirror, had to add 2.1.355 before people's computers updated. Until that version was added, sessions on those hosts might not start.

The SSH helper did not change in this release. It was the same one as in Claude Desktop 19.39161.1, so the new requirement concerned only the Claude Code version.